**`https://claude.ai/api/mcp/auth_callback`**

This URL is the OAuth redirect URI that the hosted Claude apps send when a user connects to a remote MCP server. It covers claude.ai on the web, Claude Desktop, Claude mobile, and Cowork. The connector's authorization server must register it exactly as written:

```text
https://claude.ai/api/mcp/auth_callback
```

Claude Code isn't one of the hosted apps and uses a loopback redirect instead, which the authorization server must also accept.